A solo developer is building a booking app for a chain of repair shops. He is tired of switching windows: one tool to define tables, another to load test data, a third to move the finished work to production. He would like to say what he wants and stay in one place.

The Microsoft Dataverse plugin for AI coding agents is aimed at this problem. According to its listing in the Claude plugin marketplace, it lets users build tables and forms, import or generate data, query and analyze records, deploy solutions across environments, and manage their tenant, entirely through natural language interactions. The listing says this covers the path from initial setup to production deployment, without the need to toggle between multiple tools and skills. If his app's data lives in Microsoft Dataverse, he describes each step to his coding agent in ordinary sentences.